**Q: The model behind our custom deployment has a 400K context window. How do I make Claude Code assume that number?**

Set `CLAUDE_CODE_MAX_CONTEXT_TOKENS` to the size in tokens in the environment that starts Claude Code:

```bash
export CLAUDE_CODE_MAX_CONTEXT_TOKENS=400000
```

The variable declares the context window Claude Code should assume when an LLM gateway's or custom deployment's model ID has a different real window. Whether it works alone depends on the ID:

- Unrecognized ID without `[1m]`: it applies on its own. An ID such as `claude-sonnet-latest` needs Claude Code v2.1.324 or later.
- Unrecognized ID containing `[1m]`: a value under 1M also needs `CLAUDE_CODE_DISABLE_1M_CONTEXT=1`.
- ID that resolves to a recognized model: it takes effect only with `DISABLE_COMPACT`, which disables all compaction.